**New to this. What's the simplest command-line request to see our organization's plugins?**

This curl command calls the Claude API's List Plugins endpoint, `GET /v1/organizations/plugins`:

```bash
curl https://api.anthropic.com/v1/organizations/plugins \
    -H 'anthropic-version: 2026-10-21' \
    -H "Authorization: Bearer $ANTHROPIC_API_KEY"
```

Set `ANTHROPIC_API_KEY` to an Admin API key with the `read:plugins` or `read:org_audit` scope, or to a Compliance Access Key with `read:compliance_org_data` (accepted only while the Compliance API is enabled). Keep the `anthropic-version` header, since it is required when the request omits `anthropic-beta: ce-plugins-2026-09-01`. A key with no organization of its own must also pass `organization_id`. The Plugins API is for Claude Enterprise organizations only, and not for those with HIPAA readiness enabled.